# Worked example: a PRD prompt for Claude Cowork, clause by clause

A product manager needs a PRD (product requirements document) for a problem with saved views. With a working folder containing the team's template and an earlier PRD, they give Claude Cowork this prompt:

```
Write a PRD for the saved-views problem. Interview me first about the problem, who hits it, the constraints, and how we'd measure success. Then draft it in prd-template.docx, call out the goals and non-goals, match the depth of PRD-bulk-export.docx, and flag every open question for design review.
```

**"Interview me first."** Cowork asks questions before drafting, so the problem, users, constraints and metrics come out of the product manager's head in a guided conversation ahead of any spec text.

**"Draft it in prd-template.docx."** Naming the template puts the draft into the team's section order and depth. The result reads like one of the team's documents instead of a generic spec.

**"Call out the goals and non-goals."** Non-goals are the things the team decided not to do. Stating them keeps scope honest, since reviewers rely on them as much as on the goals.

**"Match the depth of PRD-bulk-export.docx."** This file is a PRD the product manager already trusts, so it serves as the quality bar. Cowork follows its structure and depth and does not have to guess at either.

**"Flag every open question for design review."** The last three words name who acts next. Each unresolved item gets a clear owner and does not end up on a list that nobody picks up.